**Q: Will a rate limit during a scheduled run pause my Managed Agents deployment? I got `deployment.paused` overnight and nobody on the team paused anything.**

A rate limit wasn't the cause. Recoverable failures, rate limits included, do not auto-pause a scheduled deployment in Claude Managed Agents.

The `deployment.paused` webhook has two sources. One is a pause by request. The other is automatic: a scheduled run failed with a non-recoverable error, such as an archived subagent or an environment that is archived or missing. Since no one asked for this pause, check whether somebody archived a subagent or archived or removed the environment that the deployment uses.

For a scheduled run that created no session, `deployment_run.failed` fires, and fetching that deployment run gives you `error.type` and `error.message`.